**Every pod uses the forward proxy: what to change next**

Your `doctor` check passed on each pod of a running Claude Enterprise MCP tunnel on Helm, and the goal is now to take away the pods' direct route to Anthropic. If the HTTP forward proxy was added under `mcpServers`, point the Anthropic rule at it by setting `networkPolicy.egress.anthropic` in `values.yaml` to the proxy's IP ranges and port. Next, take just the proxy out of `networkPolicy.egress.mcpServers`, then apply the result to the stack. This sequence is called finishing the egress policy, and it is not safe before the check passes on every pod.